**Reading satisfaction and feedback data from the Zoom dashboard**

Feedback given after a meeting and feedback given after a webinar are read from the Zoom dashboard under separate granular OAuth scopes, `dashboard:read:post_meeting_feedback` and `dashboard:read:post_webinar_feedback`. Zoom meetings client feedback also has two: the get call uses `dashboard:read:meeting_feedback`, and the list call uses `dashboard:read:list_meetings_feedback`. For listing client meeting satisfaction, the scope refers to a survey: `dashboard:read:meeting_survey`. An `:admin` or `:master` suffix goes on each. These assignments are stated in `granular-scopes.md`, which the partner-built Zoom plugin carries in Anthropic's knowledge-work-plugins repository.